Kwame manages a channel program for a hardware vendor. The people who sell his products work for other companies in many countries, and he has a handful of coaches. He asks whether anyone has certified thousands of outside sellers without hiring a coaching army.

Google Cloud did so with Yoodli, according to Anthropic's case study of the company. Yoodli is an experiential learning platform built on Claude, where reps practice sales conversations against AI personas that listen, push back and stay in character. Google Cloud used it to certify over 15,000 partner reps globally. The case study says the program would have been extremely difficult to scale with traditional coaching alone. Manager-run roleplay takes significant manager time, while Yoodli supplies both the practice conversation and consistent, structured feedback.